# Attachment block or file frame? Two ways files reach an Inference hooks server

Developers at Claude Enterprise organizations, the only ones with access to Inference hooks, meet files in two places when they build an AI security server (the HTTPS service that returns allow or deny verdicts to Anthropic).

**Inside a prompt frame.** This frame has `"type": "prompt"` and is sent once per governed inference request, ahead of inference. An attached file shows up in `messages` as a content block, possibly beside a `text` block in the same user message:

```json
{"type": "attachment", "file_name": "q2-report.txt", "media_type": "text/plain", "size_bytes": null, "text": "Q2 revenue grew 14% quarter over quarter..."}
```

**As its own event.** A file frame has `"type": "file"`. It is a signed `POST` sent before storage for a file that a file check covers, and only when the organization has **Check files** on. Choose this when the review must happen before the file is stored.

For either frame, Anthropic waits for the server's answer or the verdict timeout.

This Python function prints who attached what in a parsed prompt frame:

```python
def print_attachments(frame):
    who = frame["actor"].get("id") or "unattributed"
    for message in frame["messages"]:
        for block in message["content"]:
            if block["type"] == "attachment":
                print(who, block.get("file_name"), block.get("size_bytes"))
```

It relies on `actor.id` because that value, for example `user_01AbCdEfGhIjKlMnOpQrStUv`, is stable for an account. The fallback is needed since `id` can be null, as can `email_address` and `groups`. `actor.type` is `"user"`, but new values may appear, so the function doesn't insist on it.